# Worked Example: Accepted, Final or Superseded?

A developer who follows the Model Context Protocol (MCP) wants to summarize a few Specification Enhancement Proposals (SEPs) for her team. SEPs are the documents through which major MCP changes are proposed, and each can be reached by number at `/seps/<number>`. She has two entries from the SEP index in front of her:

| SEP | Title | Status | Type | Created |
| - | - | - | - | - |
| SEP-3398 | Release Cycle Updates | Accepted | Process | 2026-09-17 |
| SEP-2663 | Tasks Extension | Final | Extensions Track | 2026-04-27 |

**Step 1: interpret the Accepted entry.** Her first draft says that SEP-3398 is "done". That overstates it. The Accepted status tells her that the proposal was accepted while its reference implementation is still pending. She rewrites the line as "accepted, reference implementation awaited".

**Step 2: interpret the Final entry.** SEP-2663 shows Final, which means the proposal is finalized and its reference implementation has been completed. She writes "finalized, reference implementation complete".

**Step 3: state the difference.** A teammate asks why the two are described differently. Her answer is that a completed reference implementation is the thing a Final SEP has and an Accepted SEP still lacks.

**Step 4: add a rule for a third label.** Neither entry is marked Superseded, but the team may see that status on some SEP. She notes its meaning: a newer SEP has replaced the proposal, so the summary should direct readers to the replacement.